A vice president at a mid-market buyout fund juggles four kinds of work in four files: a list of possible targets, a checklist for vetting them, a write-up for the partners' vote, and a monthly tracker for companies the fund already owns. She wants Claude to help across all of it.

The private equity add-on in Anthropic's financial services plugins is built for this workflow. It sources and screens deals, runs due diligence checklists, drafts IC (investment committee) memos and monitors portfolio company KPIs (key performance indicators). With the Financial Services marketplace added to Claude, she opens the Plugins page and adds the financial analysis core plugin first, since it supplies the shared tools and data connectors. Then she selects private equity and Add. Qualified professionals should review the resulting analysis before the fund bases a decision on it.